**Questions and answers: using Claude to get unstuck on a concept**

*What is this task, and how long does it take?*
Claude Academy lists "Map your understanding and build lessons from the gaps" as a personal task in Claude that takes 20 minutes. Claude Opus 5.5 follows your confusion back to its origin. It maps your existing understanding, pinpoints the misconception beneath the confusion, and builds learning experiences personalized around it.

*Will Claude start by lecturing me?*
No. Opus 5.5 opens with diagnostic questions that probe what you know. When it finds the point where your reasoning breaks, it rebuilds the explanation from there.

*What do I have at the end?*
A single conversation can leave you with an interactive lesson aimed at your misconception, a workbook applying the concept to your data, and a concept map that links forward to related ideas.

*What data suits the workbook?*
For a signal audit, which examines whether the criteria you screen by actually predict outcomes, attach screening or pipeline data as a CSV or XLSX file. Candidate records, interview scores, hiring decisions and outcomes are good examples. Data from outside hiring works too, provided a signal is being used to screen or sort a population. This data is optional.

*How far should I trust the workbook's figures?*
Before changing a screening step, pick one figure, such as the success rate behind your strongest signal, and recount it from the raw rows of your export. A match means you can rely on the rest of the tab. If the numbers differ, tell Claude which one is off, and it rebuilds the calculation and shows its work.